**Signing in to Claude Code with your company's identity provider**

A company that wants employees to sign in to Claude Code through its own identity provider, without maintaining an `apiKeyHelper` script, can arrange this through device management. The option arrived with Claude Code 2.1.347, released December 14, 2026. It takes two values in managed settings, both set by an admin: `ANTHROPIC_BASE_URL` and `inferenceIdpOidc`.